**`systemPrompt` recording and `snapshot: false`**

`systemPrompt` recording was switched on by default for custom prompts and appends in version 0.3.267 of the TypeScript Claude Agent SDK. With recording on, a change made to the prompt in the middle of a session takes effect at the next compaction. Per-request rendering of the system prompt can be kept by passing:

```ts
snapshot: false
```